A systems engineer at a logistics company is planning a Claude Desktop on 3P (third-party) rollout and needs to know which settings will carry over if the company deploys through the Admin Console. He notices that some managed-configuration keys have a small "Admin Console" tag beside them and others have nothing.

That tag is a badge, and it marks another kind of deployment that the key also works with. It adds to the standard routes: unless a label in its entry says otherwise, a key can be set in an MDM (mobile device management) profile or the local configuration file, or returned from a bootstrap server.

Most keys in the Connection category carry the Admin Console badge, for example `inferenceProvider` and `inferenceGatewayBaseUrl`. Some do not, such as `egressProxyUrl`, so he should confirm the badge key by key.